**I thought system content only existed at the very start of a conversation, but my Managed Agents stream shows a system message event halfway through. What is it?**

That is `BetaManagedAgentsSystemMessageEvent`, one of the server-sent events in the Claude Managed Agents (beta) session stream at `GET /v1/sessions/{session_id}/events/stream`. It represents a mid-conversation system message, so finding it partway through a session is normal.

The event carries system-role content, and that content is appended to the session as a `role: "system"` turn. If you rebuild a transcript from the stream, record it as a system turn. It is a distinct event from the user message event and from the agent's response event, `agent.message`.